**Q: Empty `content` array in a Compliance API remote session message. Was the message blank?**

Check `content_unavailable` on that entry. In the "Retrieve remote session messages" endpoint, this boolean (default false) is true when the stored content could not be returned, either because it could not be decrypted or because it exceeded the server's per-event size bound. `content` is empty in that case, so the flag separates "content withheld" from "no content". It is also true on an entry that is not a message and stands in for stored records that the endpoint does not return. On a session that is returned as the messages of the user's chat, it is true in two more cases: a message whose text is withheld, and an entry that stands for withheld tool calls.